# Five Mistaken Beliefs About Claude's Message Batches API

The Message Batches API processes large groups of Messages API requests asynchronously. Developers new to it often arrive with assumptions that need correcting.

**"Batches are only for simple text prompts."** Nearly every kind of Messages request is accepted: vision, system messages, multi-turn conversations, extended thinking, most beta features, and Resumable Messages (in beta), which continue a long response in a later request. Tool use works too, including all server tools, namely web search, web fetch, code execution, MCP connectors, advisor and tool search. Independent processing means these types can be mixed freely in one batch.

**"If tools work, async tools work."** Async tools are an exception. A batch request that puts `status` on a `tool_result` block, or that includes the `wait_20261101` tool, gets a validation error. So does the beta `server_timeout_minutes` parameter, since batch requests run on the default server timeout.

**"Anything under 100,000 requests fits."** Two ceilings apply: 100,000 requests and 256 MB. The batch is full at whichever it reaches first, so 30,000 large requests can exceed the limit while 90,000 small ones stay within it.

**"The Workspace spend limit is an exact stop."** The spend limit set for a Workspace in the Claude Console can be slightly exceeded by batches, a consequence of high throughput and concurrent processing.

**"Batches qualify for zero data retention."** They are not eligible for zero data retention (ZDR). Work that runs asynchronously has to be stored, and the Message Batches API retains data for 29 days.